**Comparing the two admin consent URLs for the Claude Office add-in**

The `/claude-for-msft-365-install:consent` command belongs to the claude-for-msft-365-install plugin in the GitHub repository anthropics/financial-services. It supplies two Azure admin consent URLs, each giving one-time approval for a tenant: one for Entra SSO and one for Outlook's Microsoft Graph access.

The Entra SSO URL is:

```
https://login.microsoftonline.com/organizations/adminconsent?client_id=c2995f31-11e7-4882-b7a7-ef9def0a0266&redirect_uri=https://pivot.claude.ai/auth/callback
```

The Graph URL for Claude for Outlook is:

```
https://login.microsoftonline.com/organizations/v2.0/adminconsent?client_id=c2995f31-11e7-4882-b7a7-ef9def0a0266&scope=https://graph.microsoft.com/Mail.ReadWrite%20https://graph.microsoft.com/Calendars.Read%20https://graph.microsoft.com/People.Read%20https://graph.microsoft.com/User.Read%20offline_access&redirect_uri=https://pivot.claude.ai/auth/callback
```

| | Entra SSO | Outlook Graph |
|---|---|---|
| Path | `/organizations/adminconsent` | `/organizations/v2.0/adminconsent` |
| `client_id` | `c2995f31-11e7-4882-b7a7-ef9def0a0266` | `c2995f31-11e7-4882-b7a7-ef9def0a0266` |
| `redirect_uri` | `https://pivot.claude.ai/auth/callback` | `https://pivot.claude.ai/auth/callback` |
| `scope` | Not in the URL | Mail.ReadWrite, Calendars.Read, People.Read, User.Read, offline_access |
| Who accepts | A Global Admin | A Global Admin |

Both URLs share a client ID and a redirect address, and they differ in the path and in the `scope` parameter. In the Graph URL, the first four permissions are each prefixed with `https://graph.microsoft.com/`, while offline_access stands alone.

Each consent is also uniform in its own way. The Entra SSO URL is the same for every customer and needs no substitution, because `/organizations/` resolves the tenant from the person who signs in. The Graph consent is the same regardless of which cloud serves the model: Claude for Outlook reads mail and calendar through Microsoft Graph, and the Graph token remains in the user's Outlook client, never going to the gateway or to Anthropic.